A trust-and-safety lead at a social writing app has automated checks marking harmful prompts every day, yet the marks pile up in a log that nobody reads. The worst offenders keep their accounts because no person ever connects the flags to them.

The comprehensive safeguard that Anthropic suggests for Claude API deployments closes this gap: an internal human review system. It flags prompts that have been marked as harmful, either by Claude when Claude is being used for content moderation or by a moderation API. People on the team then review those flags, so that they can intervene to restrict or remove users with high violation rates.

He sets up a queue that collects the marked prompts and assigns staff to work through it. When one user's violation rate is high, the reviewers restrict that account or remove it from the app.